Yolanda supports a mix of Macs and Windows PCs at a state labor department. She wants employees to open Claude Desktop for the first time and see the department's sign-in, with no setup steps of their own.

A Claude for Government fleet deployment does this through device policy. Yolanda pushes the required values, which are the bootstrap address that points the app at Claude for Government and the settings that keep it there. The Claude for Government documentation lists them. On macOS they go in a configuration profile, and on Windows they go in machine policy. They carry no secrets.

Order matters: the values should be delivered before the app. With the configuration in place first, users land directly on the organization sign-in screen. If Yolanda changes the profile later, the app must be fully quit and reopened.